A client calling a Model Context Protocol (MCP) tool needs to know which arguments the tool takes and which are mandatory. Take the sample tool `weather_current`: its string `location` appears in `"required": ["location"]`, while its string `units` is optional, with `"enum": ["metric", "imperial", "kelvin"]` and `"default": "metric"`. Both arguments are defined under `properties` in a schema with `"type": "object"`. In a `tools/list` response under protocol version `2026-07-28`, that schema is the tool's `inputSchema` field.